Searching Anthropic's list of model write-ups for the phrase "System Card", the maintainer of a crossword clue generator finds nothing for Claude 2 or Claude 3, the generations the project started on. She wonders whether Anthropic ever published anything detailed about them.

It did, under another name. The two oldest documents listed on the Claude Platform "Model cards" page carry the title "Model Card", while every other entry there is titled "System Card". The Claude 2 Model Card documents the Claude 2 models and is at https://www.anthropic.com/claude-2-model-card. The Claude 3 Model Card documents the Claude 3 models and is at https://www.anthropic.com/claude-3-model-card. Both addresses end in `model-card`, so a search or a link that assumes `system-card` misses them. For these two generations she should look for "Model Card".